**Can a coworker's message trigger your calendar?**

A coworker who types the exact words you typed in a shared Slack channel does not get your calendar. Claude never applies your tools to their request; it can offer the calendar connected on the coworker's claude.ai account. This follows from how Claude Tag scopes personal connectors: each person's connectors come into play only for the requests that person posted.